Lucia is a freelance developer wrapping up a project for a museum. One leftover callback registration remains in the museum's Claude organization, and she would rather remove it from her terminal than write a program for a one-time job.

A single curl command to the Claude API's Delete Organization Webhook Endpoint method does it. She sets `WEBHOOK_ENDPOINT_ID` to the endpoint's ID and `ANTHROPIC_API_KEY` to the API key, then runs:

```bash
curl https://api.anthropic.com/v1/organizations/webhooks/$WEBHOOK_ENDPOINT_ID \
    -X DELETE \
    -H 'anthropic-version: 2026-10-21' \
    -H 'anthropic-beta: webhooks-2026-10-07' \
    -H "Authorization: Bearer $ANTHROPIC_API_KEY"
```

The `anthropic-beta` line is mandatory, and dropping it produces `404`. So does running the command before Anthropic has turned organization webhook endpoints on for the organization. The feature is in beta and not available to organizations with HIPAA readiness enabled. A 200 reply with `type` equal to `webhook_endpoint_deleted` confirms the deletion.